`session.status_idle` needs a second field before a Claude Managed Agents client can interpret it: `stop_reason.type`. The event alone does not say that the session is finished, because sessions also go idle transiently. Examples include the gap between parallel tool executions, the wait for a `user.tool_confirmation`, and the wait for a `user.custom_tool_result`. A client breaks when the stop reason is anything other than `requires_action`, or when `session.status_terminated` arrives.